A carriage return (0x0D), a line feed (0x0A), a null character (0x00) or any character above 0x7F cannot appear raw in an HTTP header value that a Model Context Protocol (MCP) client sends. What remains permitted is horizontal tab (0x09), space (0x20) and the visible ASCII range from 0x21 to 0x7E. These limits come from RFC 9110 and are restated as the character restrictions of SEP-2243, which mirrors tool arguments into `Mcp-Param-{Name}` headers on Streamable HTTP. SEP-2243 was created 2026-02-04 and is Final, preserved as a historical record of the accepted design.